`onSessionJoin`, `onUserVideoStatusChanged` and `onUserLeave` are the three delegate callbacks that define the Canvas API subscription lifecycle in the Zoom plugin's Windows Video SDK rendering example. The Canvas API lets the SDK render video directly to a window. Self video is subscribed in `onSessionJoin`. Remote users are subscribed in `onUserVideoStatusChanged`, and only when `status.isOn == true`. Subscriptions are removed in `onUserLeave`. Below, `m_videoManager` is the example's `VideoCanvasManager`.

```cpp
void onSessionJoin() override {
    // Subscribe to self video
    m_videoManager->SubscribeToSelf();
}
```